Picture two shells open side by side, one for administering a Claude Console organization and one for everyday commands. After an `org:admin` sign-in in the first, an `ant` CLI command typed in the second can run as an admin, and so can other clients that use the active profile. This lasts until you switch the profile back. The cause is a side effect of the login command, which makes `admin` the CLI's active profile for your other shells too:

```bash
ant auth login --profile admin --admin
```